An app that depends on a particular tool call can't compel one on Claude Opus 5.6, so it steers the model through wording: the prompt states when the tool should be used. Response handling also needs a branch for replies lacking a `tool_use` block, since the call may not happen. On the request side, combine structured outputs or strict tool use with `tool_choice` set to type `auto`.